**Q: Our feed shows that a user changed their MCP tools setting, but the before and after values are both null. Is there a parameter to get them?**

A: Those values are withheld by design in some events. In a `claude_user_settings_updated` activity from the Claude Compliance API feed (`GET /v1/compliance/activities`), the `previous_value` and `current_value` of `mcp_tools_enabled` can be null or absent. When the activity's `organization_id` is null, both are always null: the change is recorded, but its values are not returned. When `organization_id` is set, the values may list only the tools that changed, or they may still be null or absent. The setting covers all of the user's organizations, so some changes are recorded without their values.